`bill_to`, a field of `billing_policy` in Linked billing (beta, Claude API), sets the payer one request at a time. The value `"user_profile"` charges the linked customer, and `"self"` charges you, as does omitting `billing_policy`. One exception removes the choice: if Anthropic has limited your organization to billing customers, you must bill the customer.